`CLAUDE_CODE_DISABLE_OFFICIAL_MARKETPLACE_AUTOINSTALL` set to `1` disables Claude Code's automatic registration of the official plugin marketplace. The effect can outlast the variable: if an interactive session skipped the registration because the variable was set, Claude Code doesn't retry that step after you unset it. The marketplace can be registered by hand at any time with this command:

```bash
claude plugin marketplace add anthropics/claude-plugins-official
```